`mcp_oauth` is the `type` value of an OAuth credential for an MCP (Model Context Protocol) server in a Claude Managed Agents (beta) vault. Beside `type`, the `auth` object carries `mcp_server_url` (the server the credential is for), `access_token`, `expires_at` (a timestamp) and a nested `refresh` block. In the Anthropic PHP SDK it is an array passed as `auth` to `$client->beta->vaults->credentials->create`; `$refresh` below is the `refresh` array.

```php
$auth = [
    'type' => 'mcp_oauth',
    'mcp_server_url' => 'https://mcp.slack.com/mcp',
    'access_token' => 'xoxp-...',
    'expires_at' => '2026-04-15T00:00:00Z',
    'refresh' => $refresh,
];
```